**Questions and answers about Warp on the Claude Marketplace**

*What is Warp?*
It is a platform for cloud software factories, meaning groups of specialized agents set up to automate engineering work.

*Is Warp's coding agent harness tied to the factory platform alone?*
No. A harness is the software that runs a model as an agent, and Warp's listing says its coding agent harness is also offered through the company's AI-native terminal and through its Agent CLI.

*What comes built in for checking results?*
Warp names evals, benchmarks and self-improvement. According to the listing, these help a team automate its development, measure performance and keep improving continuously.

*Can Anthropic bill me for the Claude usage in Warp?*
Yes, through linked billing, which is in beta. The condition is that Anthropic bills your Claude Platform organization directly. When that holds, you can link the organization in Warp, and Anthropic becomes the party billing you for Claude usage there.

*Does linked billing require a commitment with Anthropic?*
It does not. You can draw on an existing Anthropic commitment, or you can pay as you go.

*What falls outside linked billing?*
Two limits are stated. Some credits can't be used, and any subscription that Warp charges is billed separately.